**How to make a Zoom Contact Center client tolerate gaps and repeats**

These steps follow the answer patterns in the Contact Center forum-questions reference of the Zoom plugin, a partner-built Claude plugin in Anthropic's knowledge-work-plugins repository.

**Page through historical analytics without looping.** A common Developer Forum complaint is that `next_page_token`, the paging token in historical analytics endpoints, returns the same records again and again. To deal with it:

- Hold every filter parameter stable for the whole paging run.
- Send the token back exactly as it was returned, and do not change sort or filter inputs mid-stream.
- Write duplicate-page detection and stop conditions into the client code.

**Download recordings and transcripts carefully.** Developers report recording rows that exist while the media or transcript is unavailable. They also report transcript downloads that fail and payloads that differ from what they expected. The recommended handling is:

- Read the recording's duration and status before attempting a download.
- Give the not-ready state and the no-recording state their own explicit handling.
- For engagements that have only just completed, retry with bounded backoff, meaning spaced retries with a limit.
- Keep a fallback for recording metadata that arrives empty or partial.

**Reconcile state instead of counting events.** An integration should not assume that each state transition produces one event. The reference advises adding reconciliation logic instead.

Consider a reporting job that reads historical analytics and then fetches transcripts. It would fix its filters before the first request and stop when it detects a repeated page. For each recording it would check status and duration first, retry the ones from newly completed engagements a limited number of times, and use its fallback where metadata is incomplete.